Moving between the Messages API and Managed Agents on Claude Platform on AWS does not change which Claude models can receive a new system instruction partway through a conversation. One set of ten models, including Claude Opus 5.6, Claude Fable 5.2 and Claude Haiku 5.5, is listed for both. What differs is the mechanism: a `role: "system"` entry in the `messages` array for the Messages API, and a `system.message` event for a Managed Agents session. Both forms belong to the feature known as mid-conversation system messages.